`client.Messages.CreateStreaming` is the Anthropic C# SDK method for streaming a message from the Claude API. Its argument is a `MessageCreateParams` object, the type that `Messages.Create` also accepts. The result is an `IAsyncEnumerable`, which the caller iterates with `await foreach` to handle each chunk on arrival.

```csharp
using System;
using Anthropic;
using Anthropic.Models.Messages;

AnthropicClient client = new();

MessageCreateParams parameters = new()
{
    MaxTokens = 1024,
    Messages = [new UserMessageParam { Content = "Hello, Claude" }],
    Model = Model.ClaudeOpus5_6,
};

await foreach (var message in client.Messages.CreateStreaming(parameters))
{
    Console.WriteLine(message);
}
```